The Warp team's advice on writing self-improving skills begins with writing principles, not rules, and explaining the why. Giving the rationale behind a rule lets the agent reason about the problem instead of following rigid instructions, which allows better generalization. Warp founder Zach Lloyd says to construct the skill "as though you're instructing a smart person, not like you're programming a computer." He notes that direction like "Look for repeated code" works better than exhaustive variable naming rules.